Scheduling is the step in Claude Academy's AI Fluency for Scientists (beta) that makes a weekly report skill run on its own. In the same chat, tell Claude: "I want this to run every Monday at 9 a.m. We will need to figure out the best way for me to receive these news briefings. Give me your top three recommendations and what, if true, would make each recommendation the best one. Then go ahead and build the agent." Talk it through until everything is set up. If your plan can't schedule work, trigger the skill yourself each Monday.